**Request settings on `claude_code.llm_request`**

The `claude_code.llm_request` span in Claude Code's beta tracing describes how a request was made:

- `model`: the model identifier, repeated in `gen_ai.request.model`
- `speed`: `fast` or `normal`
- `llm_request.context`: `interaction`, `tool`, or `standalone`, depending on the parent span
- `effort`: `low`, `medium`, `high`, `xhigh`, or `max`

`effort` requires Claude Code v2.1.274 or later. It is missing when Claude Code sends no effort level, for example on a model that doesn't support effort.